An agency writes ad copy for several brands and keeps each brand's work in its own Claude Platform workspace. Its Python backend holds one key that works across all of them and must choose the brand's workspace at call time.

That key is a Developer API key scoped to the organization, so each Claude API request names a workspace in the `anthropic-workspace-id` header. In the Claude Python SDK, `extra_headers` sets it for a single call:

```python
client = Anthropic()  # reads ANTHROPIC_API_KEY

message = client.messages.create(
    model="claude-opus-5-6",
    max_tokens=1024,
    messages=[{"role": "user", "content": "Write a tagline for a coffee brand"}],
    extra_headers={"anthropic-workspace-id": "wrkspc_01AbCdEfGhJkLmNpQrStUvWx"},
)
```

A worker that serves only one brand can set it once, with `default_headers`, for every request from that client:

```python
workspace_client = Anthropic(
    default_headers={"anthropic-workspace-id": "wrkspc_01AbCdEfGhJkLmNpQrStUvWx"},
)
```

With a key scoped to one workspace, `extra_headers` can be omitted.